A warning about remaining messages means that a user is approaching a cap but has not yet hit it, since Claude displays these warnings ahead of time. How soon the cap arrives depends on conversation length, file attachments and message length. The cap in question is Claude's usage limit, which also applies to university-sponsored Claude for Education accounts.